On 2026-11-20, a proposal was recorded to clarify three things for a Model Context Protocol (MCP) interest group: its problem-first scope, its discovery of existing solutions, and Working Group-led escalation. The change was marked as subject to approval by the Core Maintainers. It concerned the charter of the Financial Services Interest Group (FSIG), whose first version carried the date 2026-06-25.